A hotel chain's developer notices that every guest question her app sends to Claude carries the same long set of instructions and the same property handbook. Only the guest's one-line question changes, yet the whole bundle goes out each time, and she wants quicker replies and a smaller bill.

Prompt caching fits this pattern. Caching the system prompt (the standing instructions) or the documents that every request repeats saves both time and money. Her instructions and handbook are exactly that repeated material, while the guest's question is the part that varies.

She has two routes. With the Messages API, where she writes each request herself, the Claude Academy course on giving Claude the right context teaches how to cache the repeated parts. With Claude Managed Agents, which is in beta, prompt caching is built in.